A veterinary clinic chain uses a Go worker to run a Claude Managed Agents session that reorganizes its stock spreadsheets. The worker only prints what arrives on the event stream, and some runs stall once the agent wants to take a step that needs a go-ahead.

The missing answer has to come from the worker. When a streamed event's `EvaluatedPermission` equals `anthropic.BetaManagedAgentsAgentEvaluatedPermissionAsk`, a tool call has paused for the client's decision. The Go SDK client replies with an `OfUserToolConfirmation` event addressed to the same `session.ID`, then carries on reading.

```go
for stream.Next() {
    current := stream.Current()
    if current.EvaluatedPermission == anthropic.BetaManagedAgentsAgentEvaluatedPermissionAsk {
        result := anthropic.BetaManagedAgentsUserToolConfirmationEventParamsResultDeny
        if approve(current) { // your own function; false when unattended
            result = anthropic.BetaManagedAgentsUserToolConfirmationEventParamsResultAllow
        }
        if _, err := client.Beta.Sessions.Events.Send(ctx, session.ID, anthropic.BetaSessionEventSendParams{
            Events: []anthropic.BetaManagedAgentsEventParamsUnion{{
                OfUserToolConfirmation: &anthropic.BetaManagedAgentsUserToolConfirmationEventParams{
                    ToolUseID: current.ID,
                    Result:    result,
                },
            }},
        }); err != nil {
            panic(err)
        }
    }
    // handle the event by type, then loop for the next one
}
```

No `break` follows the send, because the rest of the turn is read from the same stream.